A tabletop-game quest generator contains a home-made class that collects fragments of Claude's reply and glues them back into a whole message for the campaign archive. It exists because the code calls `client.messages.create(..., stream=True)`, and it keeps needing fixes.

That class repeats work that the Anthropic Python SDK already does. With `stream=True`, `messages.create()` returns only a raw event iterator and performs no final-message accumulation. The recommended helper, `client.messages.stream()`, accumulates state and exposes two things: `text_stream` for the text as it is generated and `get_final_message()` for the assembled message.

```python
with client.messages.stream(
    model="claude-opus-5-6",
    max_tokens=64000,
    messages=[{"role": "user", "content": "Invent a quest set in a flooded mine"}]
) as stream:
    for text in stream.text_stream:
        print(text, end="", flush=True)
    quest = stream.get_final_message()
```

The trade-off is memory: the raw `stream=True` form uses less, so it suits code that needs only the events.